Enterprise Frontier Safeguards (EFS), in beta on Google Cloud's Agent Platform, must not be used for Claude traffic that includes protected health information (PHI). The restriction has no exception for a Business Associate Agreement (BAA) with the cloud provider. A customer that holds such an agreement still has to keep PHI out of the traffic that it runs through EFS.